A film-equipment rental house keeps its gear-availability server reachable from two Kubernetes clusters. A clerk has just had Claude check on a camera kit, and the developer wants to see that call arrive. For a Helm install of a Claude Enterprise MCP tunnel, this command has to run within 2 minutes of the tool call:

```bash
kubectl -n mcp-tunnel logs -l app.kubernetes.io/component=gateway \
  -c mcp-proxy --prefix --tail=-1 --since=2m | grep "request completed"
```

The Docker Compose form is `docker compose logs --since 2m mcp-proxy | grep "request completed"`. The relevant line has the connector's hostname in `request_host`.

With two clusters, the developer reads the proxy log on both and asks the clerk to repeat the call until each one shows a new line. The exception is a procedure that names the install to test. Research preview tunnels need release 3.0.0 or later for this check.